An engineering manager at a games studio plots the things his teams create with Claude from July through September 2026. The web page category jumps in mid-August, and he is about to report that developers suddenly changed their habits.

He should first check how artifact activity is counted in the Claude API's beta organization Analytics API. Artifacts from Claude Code and Cowork report under the MIME type `text/html`, and they are counted from 2026-08-17 onward. Days before that date contain claude.ai chat artifacts only.

The two periods therefore measure different things: chat artifacts alone up to 2026-08-16, then chat artifacts together with those of Claude Code and Cowork. A rise in `text/html` at that date may reflect the wider count. He marks 2026-08-17 on the chart and compares days within each period separately.